Tokens that Google minted for some service other than Anthropic can be kept out of the Claude API exchange in Workload Identity Federation (WIF). In this Python snippet, a workload names `https://api.anthropic.com` as the intended recipient when fetching its Google identity token:

```python
import google.auth.transport.requests
import google.oauth2.id_token

AUDIENCE = "https://api.anthropic.com"
request = google.auth.transport.requests.Request()
token = google.oauth2.id_token.fetch_id_token(request, AUDIENCE)
```

The Anthropic federation rule rejects tokens addressed elsewhere once that same exact value is written into its `audience` field.